# Briefing: Competitive Research and Measurement in Anthropic's Marketing Plugin

**Subject.** Anthropic's Marketing plugin, published in the GitHub repository anthropics/knowledge-work-plugins, addresses two analytical questions: how competitors position themselves and how a company's own marketing is performing. It does so with slash commands, a skill on analytics and several data integrations.

**Commands.** To study rivals, a user types `/competitive-brief`, which researches competitors and generates a positioning and messaging comparison. To assess results, the user types `/performance-report`, which builds a marketing performance report containing key metrics, trends and optimization recommendations.

**Skill.** A skill in this plugin covers the methods of one marketing subject. The one devoted to measurement is `performance-analytics`. Its contents are key metrics by channel, reporting templates, trend analysis, attribution modeling and optimization frameworks.

**Data integrations.** The plugin works with MCP servers, which link it to outside tools. Five of them concern data and research:

- HubSpot is for pulling campaign data, managing contacts and tracking marketing automation.
- Amplitude is for pulling product analytics and user behavior data for performance reporting.
- Supermetrics is for pulling marketing data from multiple platforms for analytics and reporting.
- Similarweb is for competitive traffic analysis and market benchmarking.
- Ahrefs is for SEO (search engine optimization) keyword research, backlink analysis and site audits.

Of these five, Amplitude and Supermetrics are the two whose descriptions in the plugin's README name reporting, and Similarweb is the one described in terms of competitive analysis.